**A first elicitation round with nothing to remember**

At its first question in a multi-round tool call, an MCP server may have nothing worth preserving: the work item ID and target state come back anyway, because the client repeats the tool arguments when it retries. That is the case when the Azure DevOps `update_work_item` tool first asks how Bug #4522 was resolved. The server's `input_required` result includes the question alone, and the client's next call adds just the answer in `inputResponses`. Neither message contains `requestState`, the state field of Model Context Protocol SEP-2322 (created 2026-02-03, a historical record of the accepted design).